A meal-kit company's support tool should draft replies using guidelines saved in earlier sessions. The developer's code handles one tool call and then expects a final answer, but Claude comes back with a second request.

Several round trips are normal for Claude Platform's memory tool, available on all Claude 4 and later models. A typical exchange has six steps:

1. The user asks, for example, "Help me respond to this customer service ticket."
2. Claude calls `view` on `/memories`.
3. The application returns the directory listing in a `tool_result`.
4. Claude calls `view` on a relevant file, such as `/memories/customer_service_guidelines.xml`.
5. The application returns that file's contents.
6. Claude helps the user based on what it read.

The code therefore needs the standard tool-use loop: run each operation, return the result, send the conversation back. In the TypeScript SDK, the `betaMemoryTool` helper handles the tool interface and the loop.